**A Slack workspace outlives its Claude Tag Terraform resource**

A Claude Enterprise organization that no longer wants Terraform managing a Slack workspace doesn't lose the workspace from Claude Tag. The workspace remains, and its stored settings remain as well. A workspace where Terraform had set `enabled = true`, for instance, retains that value. This is the result of destroying the beta resource `anthropic_beta_claude_tag_slack_workspace` in Anthropic's Terraform provider.